The description of portfolio-monitoring, a skill in Anthropic's anthropics/financial-services repository, names three situations for using it: reviewing portfolio company financials, preparing board materials and monitoring covenant compliance. It also lists the phrases that trigger the skill, which are "review portfolio company", "monthly financials", "how is [company] performing", "covenant check" and "portfolio update".